**Q: An API key got written into one of our Managed Agents memory stores. I deleted the file. Done?**

Not yet. Cleaning up a secret in a Claude Managed Agents memory store (public beta) takes two steps: delete the memory, and redact the affected memory versions.

The second step is needed because of how stores keep history. A memory is a text file that persists across sessions, and each mutation to it produces an immutable snapshot called a memory version, with an ID starting `memver_...`. The snapshots taken while the key was in the file are the affected versions, and those are the ones to redact. For future sessions, supply the key through a vault `environment_variable` credential so it stays out of the store.